**Q: We changed nothing on our LLM gateway, yet its log started showing `400` responses right after developers updated Claude Code. What happened?**

New Claude Code releases add `anthropic-beta` header values and request body fields. When a gateway hasn't kept up with those additions, its log shows `400` responses after developers update, so an unchanged gateway configuration is no protection.

Take two actions. Configure the gateway to forward `anthropic-*` headers and request bodies verbatim. Then test each new Claude Code release against the gateway before it reaches developers. To control the timing, you can pin developers to a tested version with `requiredMaximumVersion`, or with `DISABLE_UPDATES` if you distribute Claude Code through your own channel.